**What a temporary scratchpad file does in Claude's coding work**

The temporary scratchpad is a habit that Claude's latest models, covered by Anthropic's prompting guidance for Claude 4.6 and later, sometimes show when they work with code. Before saving the final output, Claude may create new files, Python scripts especially, and use them for testing and iteration. The behavior is occasional rather than constant. These working files can improve outcomes, and the benefit is most relevant in agentic coding use cases.